**`bash_code_execution_tool_result_error`**

`bash_code_execution_tool_result_error` is the error form of the `content` in a `bash_code_execution_tool_result` block returned by the Claude Messages API (`POST /v1/messages`). Its `error_code` has five possible values: `invalid_tool_input`, `unavailable`, `too_many_requests`, `execution_time_exceeded`, and `output_file_too_large`. The last of these is not among the codes of `code_execution_tool_result_error`.

```json
{
  "type": "bash_code_execution_tool_result_error",
  "error_code": "output_file_too_large"
}
```